Lucas maintains a project-status widget that Claude can render several times in one conversation. His first attempt compared only against the most recent message a copy had heard, and copies flickered between active and disabled depending on who spoke last.

The MCP App supersession pattern remembers every sibling instead. Each widget keeps a `peers` Map keyed by `instanceId`, stores each incoming `BroadcastChannel` message there, and then recomputes its state across all of them. In TypeScript:

```ts
const peers = new Map<string, { orderKey: number; seq?: number; instanceId: string }>();

function recompute() {
  superseded = [...peers.values()].some(isYounger);
  render();
}

// At the end of channel.onmessage:
peers.set(msg.instanceId, msg);
recompute();
```

Here `isYounger` is the widget's comparison by `orderKey` (the server's `createdAt`), then `seq`, then instance ID. A single younger sibling among the known peers is enough to set `superseded`, and `render()` updates the display right away.